An agent built on the Claude API might be partway through a data analysis when it meets a hard call about which method to apply. In one common multimodel design, the model doing the analysis does not settle that call alone. It escalates the decision to a second model. The model that escalates is called the executor, and the model that receives the escalated decision is called the advisor. Such designs combine a frontier model with a lower-cost model so that the lower rate applies to most tokens.